A team making a code-migration tool wants a sidebar with one row per helper agent, showing whether it is working, waiting, retrying or gone. Their prototype calls the API on a timer to refresh the rows.

The session event stream in Claude Managed Agents (beta) already pushes those changes. In a multiagent session each agent runs in its own thread, and five events on the session stream describe a thread's lifecycle:

- `session.thread_created`
- `session.thread_status_running`
- `session.thread_status_idle`
- `session.thread_status_rescheduled`
- `session.thread_status_terminated`

All five include `session_thread_id` and `agent_name`. The sidebar can use `session_thread_id` as the key for a row and `agent_name` as its label, adding the row when the created event arrives and updating it on each later status event. One connection to the session stream is enough for this, since thread status transitions are part of the condensed view of subagent activity that it shows.